**Supported conversions in Confluence's async content converter**

`POST /rest/api/contentbody/convert/async/{to}`, the Confluence Cloud v1 endpoint for converting between body formats, accepts three input representations: `atlas_doc_format`, `storage` and `editor`. The first two each have five possible targets, and `editor` has one. The API reference in the confluence plugin of Anthropic's claude-tag-plugins repository lists the supported pairs as follows.

```
atlas_doc_format -> editor / export_view / storage / styled_view / view
storage          -> atlas_doc_format / editor / export_view / styled_view / view
editor           -> storage
```